A contractor set up prompt vetting for a veterinary-software vendor, then left without recording the key that proves incoming calls are authentic. The developer inheriting the server searches claude.ai for a way to display it again.

No such view exists. With Inference hooks, which let a Claude Enterprise organization's AI security server allow or deny items before Claude processes them, the webhook signing secret is generated at the first endpoint save and revealed a single time. A lost secret can't be retrieved, so the remedy is to rotate it and store the replacement securely. The server uses the secret to verify the signature on every request, the connection test included.

If the organization has no secret at all, **Test connection** reports "Signing secret required", since the test would otherwise go out unsigned. Clicking **Generate secret** under **Request signing** and testing again resolves that.